Two automation setups at a grant-writing startup run the same eval on its Claude-powered proposal drafter. One finishes every time. The other ends with its results incomplete, even though both start the runner in the background. The failing one is a one-shot headless `-p` run, and the working one is an SDK session that stays open.

`/claude-api hillclimb`, the flow that tunes an app against a fixed eval, treats these two headless modes differently. In a one-shot `-p` run, background work is stopped when the run ends, so the eval has to run in the foreground. In an SDK session that stays open, the eval is launched exactly as in an interactive session: one `Bash` call with `run_in_background: true` and a `timeout` that covers the run, normally at most 7200000 ms. The startup switches the `-p` setup to a foreground launch and leaves the SDK setup alone.